A developer writing warehouse instructions for Claude wants them used for business data questions and ignored during unrelated engineering work. Anthropic's data team published the skeleton of its main warehouse skill in June 2026, with internal specifics replaced by bracketed placeholders. It opens with frontmatter holding `name`, `version` and `description` fields:

```
---
name: [warehouse-skill]
version: [x.y.z]
description: "IF the user asks to query [the company]'s data warehouse for any
  [list of business domains] question — THEN invoke this skill. DO NOT invoke
  for [adjacent engineering tasks] or questions with no data-warehouse component."
---
```

The description follows an IF/THEN pattern that states when to invoke the skill, then says "DO NOT invoke" for adjacent engineering tasks or questions with no data-warehouse component. The team says the skeleton isn't meant to be copied verbatim; it shows the kinds of sections the team found worth writing down.